**`CLAUDE_CODE_ALWAYS_ENABLE_EFFORT` (removed)**

`CLAUDE_CODE_ALWAYS_ENABLE_EFFORT` was an environment variable that Claude Code 2.1.359 removed on January 5, 2027. The stated reason was that effort had become on by default. One case still called for a setting: Opus 4.5 running on Bedrock, Vertex AI or the gateway. For that model on those platforms, set:

```
CLAUDE_CODE_MODEL_CAPABILITIES=claude-opus-4-5=effort
```